**Design note: one smoke-test script for our Claude API samples**

*Goal.* Our repository keeps a minimal Claude API program in Ruby, PHP, Rust and Java, each using its Anthropic SDK. We want to record how every sample is created and how a shell script should start it.

*Ruby.* The sample is a Bundler project, made with `mkdir claude-quickstart && cd claude-quickstart`, `bundle init` and `bundle add anthropic`. Its file `quickstart.rb` opens with `require "anthropic"`, and we start it via Bundler.

*PHP.* Composer installs two packages together, the SDK and Guzzle held to `^7`: `composer require "anthropic-ai/sdk" "guzzlehttp/guzzle:^7"`.

*Rust.* `cargo new claude-quickstart` generates the project, and our code replaces what it put in `src/main.rs`. The dependencies come from `cargo add anthropic` and `cargo add tokio --features macros,rt-multi-thread`. Both Tokio features stay in the command.

*Java.* We keep a Gradle variant and a Maven variant, each needing JDK 25 or later. Gradle's command takes no class name, whereas Maven's names `QuickStart`.

*Script.* Every sample sits in a folder named after its language or build tool:

```bash
(cd ruby/claude-quickstart   && bundle exec ruby quickstart.rb)
(cd php/claude-quickstart    && php quickstart.php)
(cd rust/claude-quickstart   && cargo run)
(cd gradle/claude-quickstart && gradle run)
(cd maven/claude-quickstart  && mvn compile exec:java -Dexec.mainClass=QuickStart)
```

*Credentials.* On a laptop, the recommended route is `ant auth login`; the SDKs then use that sign-in unless `ANTHROPIC_API_KEY` is set. Should the script move to CI or to a server with an identity provider, we will set up Workload Identity Federation instead.